Sofia is porting a large codebase file by file, with Claude Code handing pieces of the work to helper agents. Late in a very long session, after about two hundred hand-offs, she runs into a cap on launching more.

Claude Code 2.1.212 (July 17, 2026) added a per-session cap on spawns of subagents, the helper agents Claude delegates to, in order to stop runaway delegation loops. The default was 200. Sofia has two ways forward. Running `/clear` resets the budget. Alternatively, the `CLAUDE_CODE_MAX_SUBAGENTS_PER_SESSION` environment variable overrides the default:

```
CLAUDE_CODE_MAX_SUBAGENTS_PER_SESSION=500
```

This cap counts spawns per session. It is separate from the cap on concurrently running subagents (default 20, `CLAUDE_CODE_MAX_CONCURRENT_SUBAGENTS`) that version 2.1.217 added on July 21, 2026.